**Self-hosted Agent Proxy entries in Claude Tag's network events export**

A self-hosted Agent Proxy changes what an entry means in Claude Tag's network events export, the best-effort hourly JSON record of outbound requests Claude made through Agent Proxy. For a request that the self-hosted proxy forwards itself, the entry records Anthropic's answer to the proxy. It does not record that the proxy sent the request, and so the entry has no response status.